**Q: I added the `send_slack_message` example from Anthropic's agent-sdk-workshop and ran my breakout, but nothing showed up in our Slack channel. I thought it posted for real. Did I break something?**

A: An empty channel is expected, because that example tool is mocked. The Python function, decorated with the Agent SDK's `@tool`, never contacts Slack. All it does is read its two inputs and return text describing what it would have sent:

```python
    # For the workshop: mock it. In production: call the Slack API here.
    return _text_result(
        f"[MOCK] Would have posted to #{channel}:\n{message}"
    )
```

`_text_result` is the workshop's helper that wraps a string in the result format a tool must return. For production use, the function body is where you would call the Slack API, at the spot the comment marks.